**Is there an undo after deleting through the Claude Compliance API?**

*About to test a script that finds code artifacts and deletes some. If it removes the wrong ones, can I restore them? And what permission does it need?*

Deletion is permanent, so be certain of the targets before the script runs. Removing user chats, files, projects, or code artifacts through the Compliance API requires a Compliance Access Key with the `delete:compliance_user_data` scope.

Since your workflow both reads and deletes, split it across two Compliance Access Keys: one that holds the read scope for the lookup step, and another that holds `delete:compliance_user_data`. If the read key ever leaks, whoever has it cannot delete data. Keep both keys in a secrets manager.